**Q: My store runs on Shopify. Am I right that the Website Redesign & Landing Page Design plugin gives Shopify shops something beyond the HTML page?**

Yes, that's correct. The plugin's listing in the Claude marketplace says, "For a Shopify shop, you also get a section file." A Shopify merchant therefore ends up with two things: the finished HTML page, which the listing describes as a new version of the linked page built with the owner's photos, prices and colors, and the section file on top of it. The listing ties the section file specifically to Shopify shops, so the extra file depends on your shop being on Shopify.